Testing the connection to a Model Context Protocol (MCP) server takes no credentials with the Rust client from the MCP client tutorial, since connecting and listing tools work without a key. After those steps, a client with no key reports how to set one (`export ANTHROPIC_API_KEY=your-api-key-here`) and returns `Ok(())` without opening the chat. The tutorial's Python and TypeScript clients behave the same way. An empty value counts as unset in the check on `ANTHROPIC_API_KEY`:

```rust
client.connect_to_server(&server_args).await?;

if std::env::var("ANTHROPIC_API_KEY").map_or(true, |key| key.is_empty()) {
    // prints how to set the key
    return Ok(());
}
```